`responded`, `window_ended`, and `ended_by_anthropic` are values of `status.reason.type` on a closed Safety Case, one whose `status.type` is `closed`, in Anthropic's beta Safety Cases API (Compliance API).

| Value | Meaning |
| --- | --- |
| `responded` | Anthropic has your response. |
| `window_ended` | No valid response reached Anthropic within 7 calendar days of `created_at`. |
| `ended_by_anthropic` | Anthropic ended the case before that point. |

Anthropic can add close reasons, so code should accept others too.